**If the analyzing-financial-statements skill compares a company to an industry benchmark, I can treat that benchmark as a firm standard, can't I?**

No. The analyzing-financial-statements skill in Anthropic's claude-cookbooks repository says in its own limitations that industry benchmarks are general guidelines. That is one of four limitations it lists. The skill also requires accurate financial data to work from. Some ratios may not apply to all industries, so a given measure may not be relevant to the company you are studying. The last warning is that "Historical data doesn't guarantee future performance."